**Three labels for an inventory of MCP servers**

Tomás administers internal tools at a shipping company and keeps a spreadsheet of its Model Context Protocol (MCP) servers and clients. His compatibility column says "old style", "new style" and "both, I think", and colleagues read those labels differently.

The MCP specification defines terms that fit the column:

- **Modern** describes protocol versions that convey version, identity and capabilities as per-request metadata. These are revision `2026-07-28` and later.
- **Legacy** describes protocol versions that establish a session with an `initialize` handshake. These are `2025-11-25` and earlier.
- **Dual-era** describes an implementation that supports both modern and legacy versions.

Tomás marks a server that speaks only `2025-11-25` as legacy and one that speaks only `2026-07-28` as modern. A client or server that handles both `2025-11-25` and `2026-07-28` goes in as dual-era.